**`became_served_version`**

`became_served_version` is an optional boolean (or null) on the `claude_plugin_version_created` activity in Anthropic's Compliance API (`GET /v1/compliance/activities`). It reports whether the new plugin version became the plugin's served version as soon as it was created. When it is true, there may be no `claude_plugin_served_version_updated` record for that change. When it is false, the served version stayed as it was, and a later switch to this version is logged as `claude_plugin_served_version_updated`.